During a design review for a CAD-scripting agent, someone points out that each customer's sandbox holds only that customer's Claude credential, yet the sandbox can still reach the cloud provider's metadata server and has an identity token mounted. The team wonders whether that matters.

It does for Linked billing, which is part of Claude Platform OAuth, a Beta Service. A sandbox that runs on one customer's OAuth access token should have no mounted identity token and no access to a cloud metadata server. Either one could supply a JWT that matches your app's client authentication or one of your federation rules. Code holding such a JWT could authenticate as your app or as one of your service accounts, going beyond the single customer that the access token can bill. The team removes the mount and blocks the metadata server before launch.